**Q: `ANTHROPIC_BASE_URL` exported in my shell reaches some background sessions and not others. What's the rule?**

In Claude Code's agent view (research preview), a gateway URL exported only in the shell is forwarded, with your exported `ANTHROPIC_CUSTOM_HEADERS` and credential, only if the supervisor (which stops and restarts background session processes) was itself started from a shell exporting the same gateway. Even then, it happens only when you:

- Background your own session with `←` or `/background`
- Dispatch a session into the directory you're in
- Wake a stopped session in that directory by attaching or replying
- Restart a session in that directory with `claude respawn`

A forwarded gateway applies to that session's running process only, and Claude Code never writes it to disk. A settings file's `env` block avoids these limits.